"Mistake or misidentification" is the statutory test for a DMCA §512(g)(3) counter-notice, according to the takedown skill in Anthropic's claude-for-legal ip-legal plugin. The person countering must hold a good-faith belief that the material was removed for one of those reasons. The skill gives four grounds that can support the belief: the use is licensed, the use is fair use, the material is not actually infringing, or the sender of the takedown doesn't own the work.